When a 2000x1250 desktop is sent to Claude at 80 percent size, the image measures 1600x1000, and a click that Claude requests at (400, 240) belongs at (500, 300) on the real screen. Claude answers in the pixels of the full-display screenshot it was given, so the application converts back. In Python:

```python
scale = 0.8
scaled_width = int(screen_width * scale)
scaled_height = int(screen_height * scale)

screen_x = x / scale
screen_y = y / scale
```

Resizing the capture and dividing the coordinates by that same scale factor are the only two steps that the Claude API toolset `computer_toolset_20260801` needs for a screen above the model's image limit.